Keep your clients stopped a little longer once the old release of self-hosted Claude Managed Agents is up. They come back only after an agent in a freshly started session has run a command at your request. For that trial, the port-forwards and workers that you stopped during the rollback must be running again. This is the rollback's result check, and a failure here or in any previous step means troubleshooting the deployment.